# Self-Test: Thinking and Effort With the Claude API Java SDK

Thinking is the reasoning Claude performs for a request, and effort is a request setting with levels such as `HIGH`. Answer all four questions before reading the key.

1. A request to a Claude model older than 4.6 contains the lines below. What is wrong?

```java
.maxTokens(2000L)
.thinking(ThinkingConfigEnabled.builder().budgetTokens(2000).build())
```

2. Which thinking mode is recommended for Claude Sonnet 4.6, and who decides the amount of thinking?
3. `block` is a `ContentBlock` holding text. Compare `block.asThinking()` with `block.thinking()`.
4. Why does `MessageCreateParams.builder().effort(OutputConfig.Effort.HIGH)` fail to compile?

## Answer key

**1.** `ThinkingConfigEnabled` with `budgetTokens` is the right mechanism for pre-4.6 models, but the budget has to be less than `maxTokens`, and here the two are equal. Any value from the minimum of 1024 up to 1999 would satisfy both limits.

**2.** Adaptive thinking, which is recommended for Claude 4.6+ models: Sonnet 4.6+, Opus 4.6+ and Fable / Mythos 5, 5.1 and 5.2. Claude itself decides, dynamically, when to think and how much.

**3.** `asThinking()` throws, since the block is the wrong variant; it belongs behind an `isThinking()` check. `thinking()` returns an `Optional<T>`, empty in this case, which works with `.ifPresent(...)` or `.stream().flatMap(...)`. The `.text()` accessor follows the same `Optional` pattern.

**4.** The request builder does not define `.effort()`. The setting is nested in `com.anthropic.models.messages.OutputConfig`:

```java
.outputConfig(OutputConfig.builder()
    .effort(OutputConfig.Effort.HIGH)
    .build())
```